**Q: Which skills do Anthropic's own Claude Code engineers string together to check their work?**

According to Delba de Oliveira's July 22, 2026 article on verification loops, members of Anthropic's Claude Code team used skill chaining, where one skill calls another at its end, in their day-to-day work. She listed four skills:

- `/code-review` hunts for bugs.
- `/simplify` cleans up the diff.
- A `/verify` skill confirms end-to-end behavior.
- A custom `/design` skill checks against guidelines in a `DESIGN.md` file if the change touched UI.

The `/design` step is conditional on a UI change, and it is described as a custom skill. De Oliveira is herself a member of the Claude Code team.